**How do I see who a member's plugin has been shared with through the Claude API, and what order do the results come back in?**

Use the List Plugin Shares endpoint, putting the Plugin's ID in place of `{plugin_id}` in the path:

```
GET /v1/organizations/plugins/{plugin_id}/shares
```

This endpoint of the Claude API covers member-owned Plugins, meaning Plugins whose owner is a member of the organization. It returns the shares that the owner has given for that Plugin. The list is ordered by when each share was granted, with the most recently granted share at the top and older ones after it. If you want to know which share the owner gave last, look at the first entry in the results.